**Q: I only want the analysis, not rebalance prep. Which steps does the Claude for Financial Advisors portfolio review run then?**

Say so when you invoke it, because analysis only versus full rebalance prep is one of the optional inputs to Anthropic's portfolio-rebalance-review skill. On the analysis-only path, the skill tells Claude to skip Steps 3–5. The review covers Step 1 (performance and holdings), Step 2 (drift analysis) and Step 2b (Portfolio Analytics, which depends on a connected analytics platform), then jumps from Step 2b to Step 6. There, Step 6 writes the drift analysis on its own. The Step 5 memo is among the things skipped.